A liability cap can be effectively eliminated by one broad carveout, such as an exception for "any breach of Section X" when Section X covers most of the contract's obligations. Three other weaknesses commonly appear alongside it: carveouts that are lopsided in the drafter's favor, one party's breaches lacking a consequential damages exclusion, and a cap tied to a fraction of fees paid, like "fees paid in the prior 3 months" on a low-value deal. These four make up the common limitation of liability issues in the `/review-contract` skill of Anthropic's legal plugin.